Lin works on a school scheduling app and needs to restructure how a student record is stored. Dozens of components read that record, and she fears leaving one stale reference or a broken migration behind.

According to Anthropic's article on the key benefits of agentic coding, Claude Code specifically excels at multi-file operations like this, which traditionally require deep system knowledge. The article says Claude Code reads the entire project structure, understands build configurations, recognizes framework conventions and maintains consistency across changes. For a refactor of a data model that impacts dozens of components, it says Claude Code ensures every reference updates correctly, all type definitions align, and database migrations handle edge cases properly. Those are the exact failure points Lin is worried about.